Model choice, meaning the decision about which model an application calls on Claude Platform, can stand in for prompt engineering when the goal is latency or cost. Anthropic's guidance says that choosing a different model can sometimes improve these two more easily than working on the prompt. The word "sometimes" limits the claim: a model change is an option to weigh for latency and cost, and it is not always the easier route.